**Q: Does Anthropic always call out to my issuer URL? A colleague insists Workload Identity Federation can't work unless `issuer_url` is reachable from the internet.**

Your colleague is right only some of the time. Three setups exist in which Anthropic never fetches `issuer_url`: the `explicit_url` JSON Web Key Set (JWKS) mode, the `inline` JWKS mode, and `discovery` mode when `jwks.discovery_base` is set. In those cases the value is only compared, as a string, with the `iss` claim of the incoming JWT. An internal hostname or a non-standard port is fine there.

The URL rules (`https`, port `443`, public DNS hostname) cover only addresses that Anthropic connects to, so they still bind a `jwks.url` or `jwks.discovery_base` that gets fetched. The string comparison is exact, and a mismatch with `iss` returns a 401 `authentication_error`.